Boris Cherny, the creator of Claude Code at Anthropic, challenged a familiar engineering trade-off in his "Office Hours with Boris Cherny" conversation with Niklas Gustavsson of Spotify. People often set reliability and quality on one side and speed on the other, and Cherny said this felt to him like a false dichotomy. His reasoning was that a team wanting to go faster needs to automate its quality practices so they are better encoded. Instead of living in someone's head, a practice goes into a skill, a CLAUDE.md file or some set of instructions that Claude can carry out.